While connecting a newsroom's story archive to Claude Enterprise, an engineer finds that setup of the MCP tunnel now fails, and claude.ai shows "Limit of 2 certificates reached". One of the two certificates on the tunnel isn't in use.

Those certificates are certificate authorities (CAs), which sign the server certificate that identifies the newsroom's proxy to Anthropic. A tunnel holds at most 2 CAs, and every CA certificate that isn't revoked counts, even an expired one.

Setup repairs for a Claude Enterprise MCP tunnel include two relevant actions: revoking an unused CA and running setup again. Both are described at https://platform.claude.com/docs/en/agents-and-tools/mcp-tunnels/claude-enterprise/repairs. The setup component uses a setup token to add, view, and revoke the tunnel's CAs. An Owner or Primary Owner creates that token in claude.ai with a lifetime of 1 or 7 days, and an Owner revokes it after setup.